To show friendly labels for one-of-many choices in MCP (Model Context Protocol) elicitation while staying within JSON Schema, each option becomes an object that carries both its value and its label:

```json
{"type": "string", "oneOf": [{"const": "#FF0000", "title": "Red"}, {"const": "#00FF00", "title": "Green"}, {"const": "#0000FF", "title": "Blue"}], "default": "#00FF00"}
```

No `enumNames` property is needed. Green is preselected by naming its `const`, the hex code. This `oneOf` pattern is the titled single-select enum, `TitledSingleSelectEnumSchema`, from proposal SEP-1330 (created 2025-08-11). Anything changed in the protocol after finalization is found in the current specification rather than in the SEP.